**Stream Session Thread Events (Claude API, beta)**

Stream Session Thread Events is a beta endpoint of the Claude API for Managed Agents sessions. It is called with the GET method and delivers the events of one thread within a session as server-sent events.

```
GET /v1/sessions/{session_id}/threads/{thread_id}/stream
```

The stream is scoped to the thread named in the path, so a connection carries that single thread's events. Example requests send the beta header `anthropic-beta: managed-agents-2026-04-01`.